Enterprise identity integration is one of the in-scope topics of the Model Context Protocol (MCP) Authorization Interest Group. It concerns the requirements and friction points that come up when MCP servers are connected to enterprise identity providers (IdPs) such as Okta, Entra ID, Ping, and Keycloak. Single sign-on (SSO), tenant isolation, and admin consent flows are all part of the topic.